Planning to let the SDK recover from refusals on its own? Check three things first: that your calls go to the Messages API, that your model is among the select ones supported on your platform, and that a beta feature is acceptable, since no platform lists it at any other status. The feature in question is client-side fallback, middleware in the Claude SDKs that retries a refusal on other models. If your workload runs on Managed Agents, it fails the first check, because client-side fallback isn't available there.